**My Claude Code artifact publish was blocked with a line ending in "should go through." Do I have to get Claude to merge in the newer version before retrying?**

Not with that ending. Fetching and merging is the fix for lines that end with `Claude needs to work from that newer version first`. Yours says the artifact hasn't changed since, for example:

```text
Not published: Claude sent the same content again after a newer version of the artifact turned it away. The artifact hasn't changed since, so publishing it once more should go through.
```

The `Claude sent its changes again over the same file` wording can also end with `should go through`. In either form, if Claude stopped at the message, just ask it to publish again.